**`xhigh` and `max` with long deliverables**

`xhigh` and `max` are the two effort levels above the default `high` on Claude Fable 5.1. At these settings the model can think for longer before it begins writing a long deliverable. As a result, such outputs may take a long time to arrive or may hit `max_tokens`. Leave room for long outputs when running either level.